**The Multiagent extension for the Linear bridge**

Multiagent is the extension that gives the Linear × Claude Managed Agents bridge a coordinator with a roster of subagents. It is configured by adding a `multiagent` setting to the agent file `agents/linear-assistant.md`, where `<other>` stands for the name of another agent's file. The roster entry is a file path, and `ant apply` resolves that path and pins the version.

```
multiagent: {type: coordinator, agents: [./<other>.md]}
```